**A tester can't sign in with Claude**

When someone testing your OAuth app or connector sign-up fails to sign in with Claude, which is a beta service, look at the app's **Who can link** value in the Claude Console. A value of **Test users only** points to a simple fix: enter that person's email address in the app's **Test users** list.